It is a junior analyst's first week at a subscription software company, and he has been asked to look into renewals. He doesn't yet know what data exists in Sisense, which of it he can reach, or how customer records relate to invoices.

Sisense MCP, the connector between Claude and Sisense analytics, supports this kind of orientation. Through it he can discover the data sources that his account can access. He can then pick a model and inspect its tables and fields, including how they join. The models are the ones his organization's data team maintains, so he is reading the structure that his later answers will be grounded in. Requests run as the signed-in Sisense user, which means the list of data sources reflects his own permissions and may differ from a colleague's.